**Running accuracy in the Claude Cookbook RAG evaluation**

The end-to-end evaluation in the Claude Cookbook guide "Retrieval augmented generation" (July 2, 2024) prints running accuracy while it works through its 100 questions. In one recorded run, Claude 3 Haiku generated the answers and Claude 3.5 Sonnet judged them. Halfway through, the run reported 0.68 accuracy, and each question took roughly 4 to 5 seconds. Re-running on current models will give different absolute values.

```
Processed 50/100 questions. Current Accuracy: 0.6800
```